A greeting-card company labels its token requests so that holiday batch jobs can be told apart from everyday ones. The developer wants Claude access to depend on those labels, or on the AWS organization, in addition to the role.

Workload Identity Federation supports this through a condition on the federation rule, the Anthropic resource that maps incoming tokens to a service account. A token from AWS STS `GetWebIdentityToken` has the role ARN in `sub`, and it also carries a claim named `https://sts.amazonaws.com/`. Four kinds of values sit under that claim:

- `aws_account`
- `org_id`
- `principal_id`
- `request_tags`, holding any tags the caller passed

For finer control than role and audience matching, the rule can test these values with a `condition` written in Common Expression Language (CEL). The company's labels would appear under `request_tags`, and only if the workload passed them.